# Predicting Agent Proxy's verdict: three questions to ask in order

When Claude runs `curl` in a Claude Tag support channel, the request travels through Agent Proxy, Claude Tag's network layer. The questions below help you work out the result ahead of time. They refer to domain entries, the allow and block rules for hosts that live in Claude Tag Bundles and are managed with the beta Claude Tag API (Claude Enterprise organizations only).

**Question 1: How many entries or credentials match the request?**

If exactly one does, it settles the matter. An allow entry lets the request through, and a block entry refuses it. A credential, which is what you add for a service that needs a key or password, requires no allow entry beside it. With several matches, go to question 2. With none, go to question 3.

**Question 2: Where are the matching Bundles attached?**

Level comes first: a channel's Bundles take precedence over its workspace's. Only among matches at the same level does a block entry win. Take `uploads.example.com`, blocked in the workspace's Bundle and allowed in one channel's Bundle. A matching request from that channel is allowed, which is why a host meant to stay blocked has to be checked in every Bundle.

**Question 3: Does a limited allow entry name the host?**

If an entry names the host and allows only some methods, as the default does, or only some paths, Agent Proxy refuses the unmatched request. A `POST` to a host that has just a default allow entry ends this way. If no such entry exists, the network access setting of the channel's environment decides. The environment is the sandbox that Claude works in.